**Any prompt trick to get Claude to actually check its answer with code?**

Say so in plain words. When the code execution tool is included in a Claude API request, a supported model such as `claude-opus-5-6` runs code in response to explicit requests to "run," "compute," or "execute." Borderline questions, where a direct answer is also plausible, are the ones that need this. Adding a phrase like "run code to verify this" makes your intent clear. In Python:

```python
import anthropic

client = anthropic.Anthropic()

response = client.messages.create(
    model="claude-opus-5-6",
    max_tokens=4096,
    messages=[{"role": "user", "content": "Is 7919 prime? Run code to verify this."}],
    tools=[{"type": "code_execution_20250825", "name": "code_execution"}],
)
```

The `server_tool_use` blocks in the response show the commands that were run.